**Our alerting watches for error events. Would it catch an unprepared Mac?**

*We add macOS hosts to a self-hosted Claude Managed Agents environment (beta) fairly often, and someone will eventually skip the `/mnt/memory` steps.*

An alert on error events would miss this case, since none is emitted. On a Mac without the setup, the worker is unable to create the directory for the session's memory store, and it fails the work item. The session then just remains idle. Verify each new Mac before starting its worker:

```bash
ls -ld /mnt /mnt/memory
```

A prepared host prints a first line ending in `/mnt -> System/Volumes/Data/mnt` and a second line showing the worker's user as the owner of `/mnt/memory`.